An engineering lead at a finance software company has to recommend one AI model provider and wonders what tipped the decision for a comparable business. Campfire, an accounting software provider for high-growth tech companies, evaluated multiple AI models and selected Claude. Anthropic's case study of Campfire gives three reasons.

First, Claude demonstrated superior performance in Campfire's own internal benchmarks, so the comparison rested on Campfire's tests. Second, Anthropic provided technical support and implementation blueprints that accelerated Campfire's product development. Third, Anthropic's established trust in the industry was essential for Campfire's customers, who are security-conscious accounting and finance teams. Of the three, one concerns the model's measured performance, one concerns help with building the product, and one concerns how Campfire's customers regard the provider.